Keeping a particular person from signing in again through Sign in with Claude (beta) is the app's own job: it blocks the `sub` found in that user's ID token claims. The value remains the same after the link between app and Claude account is ended, so the block still matches. Ending the link, known as unlinking the sign-in connection, does not by itself block anyone.